**Does archiving a shared Claude project remove its members?**

*I archived a project I'd shared with several coworkers, figuring that would clear the member list. That revokes their access, right?*

It doesn't. Archiving a Claude project neither resets its sharing permissions nor removes members. All members, their permission levels and the project knowledge are preserved, and everything is restored exactly as it was when you unarchive the project. To revoke someone's access, remove that person in the project's sharing settings. The project creator does this in the sharing menu by clicking the member's current role and selecting "Remove access." Project sharing is a feature of Team and Enterprise plans.